A production issue, such as high latency reported by a PagerDuty alert, can call for an investigation that takes several steps and proceeds autonomously. The Honeycomb plugin for Claude includes an agent intended for that kind of multi-step investigation, carried out using Honeycomb. The agent's name is `honeycomb-investigator`.